# How to add example summaries to a Claude summarization prompt (Python)

A plain "summarize this" request gives loosely structured output. The Claude Cookbook guide "Summarization with Claude" (published August 7, 2024) improves on it with multi-shot prompting, also called few-shot prompting: three example documents, each paired with a finished summary, go into the prompt so that Claude can see what kind of summary is wanted and give its answer more structure.

1. Collect three documents and a summary for each. The notebook imports them from its data directory.
2. Keep the original request, and add "Do not preamble." This holds the reply to the summary itself, without a conversational opening. It matters most in a prompt like this one, which has few other instructions.
3. After the line "Use these examples for guidance in summarizing:", put each pair in numbered XML tags: `<example1>` holds `<original1>` and `<summary1>`, and examples 2 and 3 repeat the pattern.
4. Send the prompt through the Messages API with a legal-analyst system prompt and a default `max_tokens` of 8192.

```python
from data.multiple_subleases import document1, document2, document3, sample1, sample2, sample3

def basic_summarize_multishot(text, max_tokens=8192):
    prompt = f"""Summarize the following text in bullet points. Focus on the main ideas and key details:
{text}
Do not preamble. Wrap your entire summary in <summary></summary> tags.
Use these examples for guidance in summarizing:
<example1>
<original1>
{document1}
</original1>
<summary1>
{sample1}
</summary1>
</example1>
<example2>
<original2>
{document2}
</original2>
<summary2>
{sample2}
</summary2>
</example2>
<example3>
<original3>
{document3}
</original3>
<summary3>
{sample3}
</summary3>
</example3>
"""
    response = client.messages.create(
        model="claude-sonnet-5-5",
        max_tokens=max_tokens,
        system="You are a legal analyst known for highly accurate and detailed summaries of legal documents.",
        messages=[{"role": "user", "content": prompt}],
        stop_sequences=["</summary>"],
    )
    return get_text(response).split("<summary>", 1)[-1].strip()
```

Here `client` is the API client and `get_text` is the notebook's helper that returns the text of the reply.